How much needs to be written to pick a model for a new Managed Agents (beta) agent? When `standard` speed is fine and nothing else needs tuning, one string does it: `model="claude-opus-5-6"`. Adjusting speed, effort level or serving geography calls for an object instead, with the model name under `id` and the keys `speed`, `effort` and `inference_geo` added as needed. That object is the `model` config.

```typescript
// TypeScript: `model` for client.beta.agents.create
const model = { id: "claude-opus-5-6", effort: "medium", inference_geo: "global" };
```